The troubleshooting reference of the nextflow-development skill, in Anthropic's bio-research plugin, treats two result problems in nf-core ATAC-seq runs. A low FRiP score calls for checking library complexity in the `plotFingerprint/` directory and may indicate over-transposition. When few peaks are called, the reference suggests changing the threshold with the first flag below or using broad peaks with the second:

```bash
--macs_qvalue 0.1
--narrow_peak false
```